**Q: Which Anthropic bot collects training data, and what happens if I restrict it?**

ClaudeBot is the one. It collects web content that could potentially contribute to training Anthropic's generative AI models, with the goal of making those models more useful and safer.

When your site restricts ClaudeBot, Anthropic reads that as a signal that your site's future materials should be left out of its AI model training datasets. The signal is about material going forward. You send it through robots.txt in your top-level directory:

```
User-agent: ClaudeBot
Disallow: /
```

ClaudeBot is only one of Anthropic's three robots. Claude-User handles user-directed retrieval and Claude-SearchBot handles search, and each has its own name so you can treat it differently.